**The key is on the laptop, but the session ignores it**

Yuki administers Claude Desktop on third-party (3P) for a translation agency whose Claude apps gateway sends `code` settings to Code sessions. Following a guide, she added a key to `managed-settings.json` on each laptop, yet the sessions behave as before.

The file holds the device's Claude Code managed settings, the administrator policy for Claude Code. By default, a Code session that gets a Claude apps gateway's `code` settings or server-managed settings ignores most keys in the device's managed settings. Yuki adds her key to the gateway settings too. An organization with server-managed settings would add it there instead. The exception in both cases is a guide that rules those settings out.

She considers the wider reach first: server-managed and gateway settings also apply to Claude Code outside Claude Desktop, such as in the terminal.